**Q: I'm new to this and I honestly don't always follow what Claude changed. How would I word a request for it to explain the change and test me?**

A: Anthropic's Thariq Shihipar offers wording for his quiz pattern in "A field guide to Claude Fable 5: Finding your unknowns" (July 6, 2026):

"I want to make sure I understand everything that's happened in this change. Give me an HTML report on the changes for me to read and understand with context, intuition, what was done, etc. and a quiz at the bottom on the changes that I must pass."

The request has two parts. First comes an HTML report covering context, intuition and what was done. Below it sits a quiz on the changes, which he must pass.